**When paying more finds nothing faster**

Sometimes the strongest Claude API configuration within the cost limit turns out to be the very one that wins at no more than today's cost. The report then states that one configuration holds both places. A user who asked for, say, replies under four seconds also needs to read whether each result reaches that target. Finally, one option is advised along with the conditions that would tip the advice the other way. These statements complete the side-by-side latency result, and the choice stays with the user.